**Q: Effort only changes how long Claude thinks, doesn't it? My Claude Opus 5.6 agent mostly calls tools, so I figured it wouldn't matter.**

It matters. The effort parameter (`output_config.effort` in the Messages API) applies to every output token on Claude Opus 5.6 and the other models that support it. With tools, it shapes both the calls and the explanations around them.

Lower levels tend to make fewer tool calls and merge several operations into them. They also tend to go straight to action with no preamble and to confirm completion tersely.

Higher levels might call tools more often, lay out the plan before acting, summarize changes in detail and write more comprehensive code comments. These are tendencies, so check how your own agent responds at each level.